Subscription scope in Managed Agents webhooks is decided at emission time. Each endpoint subscribes to specific `data.type` values, and an event goes only to the endpoints subscribed to its type at the moment it is emitted. If none were subscribed, the event is never delivered. Adding the subscription afterward does not backfill earlier events, so subscribe to a type before you need it. Subscriptions are set in the Console under Manage -> Webhooks.